About 30 minutes per run is the time Cyera's VP of AI, Steve Klementowski, estimated he saves on answering Slack direct messages. Replies arrive already drafted from research across Snowflake, past call recordings, Notion, Google Drive and his calendar, so his remaining step is to open Slack and hit send. He starts the process by hand, and he calls it his DM triage, one of the Claude workflows at Cyera.